`listen.trusted_proxies` is the Claude apps gateway setting where operators list the source ranges of a load balancer placed in front of the gateway. It is needed when that load balancer appends each client's address to the `X-Forwarded-For` header. Without the ranges listed, all developers share a single per-IP sign-in limit. The gateway also uses the load balancer's IP when it evaluates `access_control` lists and when it records audit events.